**Finding out which model answered in Slack, and where to adjust Claude's behavior**

To see which model produced an answer from Claude Tag, look directly below the answer in Slack. A channel's default model is set by admins, and users are able to pick another one. To tailor how Claude works in a channel, open the **Configure** link in the same spot; it is absent from DM replies and from replies in org-shared channels. The model name and the link both sit in the reply's footer.